**Q: What should my service do if a Claude Fable 5.2 request gets refused by a classifier? Just surface a failure to the user?**

Failing outright isn't your only choice. Requests to Claude Fable 5.2 (`claude-fable-5-2`) can meet classifier refusals, and Claude Platform's approach to them goes by the name "refusals and fallback." It has two parts: your application handles the refusal, and the request is retried on another Claude model.

When you design a service around Claude Fable 5.2, plan for that path. Treat a classifier refusal as a case your code handles, and decide which other Claude model should serve as the fallback. The retry goes to that different model.